# Code review: hint matching in an MCP client

The TypeScript function under review picks a model when a Model Context Protocol (MCP) server sends `sampling/createMessage` with `ModelPreferences`, the server's model selection preferences. It targets schema version 2026-07-28, where `ModelPreferences` and `ModelHint` are deprecated (SEP-2577) but stay specified for at least twelve months.

```ts
function pickModel(prefs: ModelPreferences, available: string[]) {
  return available.find(m => prefs.hints?.some(h => h.name === m));
}
```

The test input is:

```json
{"hints": [{"name": "claude-3-sonnet"}, {"name": "claude"}], "costPriority": 0.3, "speedPriority": 0.8, "intelligencePriority": 0.5}
```

**Equality is too strict.** A client SHOULD treat `name` as a substring of a model name. The hint `claude-3-5-sonnet` should match `claude-3-5-sonnet-20241022`, `sonnet` should match both that model and `claude-3-sonnet-20240229`, and `claude` should match any Claude model.

**The loops are inverted.** Iterating over `available` lets the client's list decide the winner. With multiple hints, the client MUST evaluate them in order and take the first match, so `claude-3-sonnet` gets its turn before `claude`.

**`name` can be absent.** It is the only declared field of `ModelHint` and it is optional. Other keys are currently unspecified, and this client can interpret them as it chooses.

```ts
function matchHints(prefs: ModelPreferences, available: string[]) {
  for (const { name } of prefs.hints ?? []) {
    if (name === undefined) continue;
    const matches = available.filter(m => m.includes(name));
    if (matches.length > 0) return matches;
  }
  return [];
}
```

Returning every match leaves room for a tie-break. Hints SHOULD outrank the numeric priorities, yet the client MAY use those priorities to select among ambiguous matches. An empty list is no failure: the preferences are always advisory, the client MAY ignore them, and it decides how to balance them against other considerations.